**My app has a "regenerate" button for answers that stopped partway. What exactly should it send, and what happens to the text on screen?**

For an unfinished turn under Resumable Messages, a Claude API beta, starting again means a request with no resumption token and none of the blocks that the turn produced. On the client side, clear that turn's output from the display.

Check the context window first. If it's full, shorten the conversation and then start again. Apps that use message threads have one more rule: the fresh attempt goes out as a new create request containing the full conversation, since only adding a `user` message is exempt from that requirement.